**Refactoring walkthrough: from scattered print statements to one middleware (Anthropic Python SDK)**

Suppose a Python codebase calls Claude from a dozen modules, and each call site prints a line before and after the call. Logging of this kind is a cross-cutting concern: it applies to every request and belongs to no single module. Middleware, a hook in the Anthropic SDK that runs your code around each HTTP request, is intended for such concerns. Besides logging, they include custom retries, request annotation, and a fallback model for declined requests.

**Step 1.** Write the behavior once, as a function that takes the outgoing request and the next handler.

```python
from typing import Any

from anthropic import Anthropic, APIRequest, APIResponse, CallNext


def logging_middleware(request: APIRequest, call_next: CallNext) -> APIResponse[Any]:
    print(f"-> {request.method} {request.url}")
    response = call_next(request)
    print(f"<- {response.status_code}")
    return response
```

The types `APIRequest`, `APIResponse` and `CallNext` come from `anthropic`, while `Any` comes from `typing`.

**Step 2.** Check that the function has the three parts of a middleware. The first `print` is outbound code, since it precedes the forwarding call. `call_next(request)` hands the request to the next handler. The second `print` is return-path code, since it follows that call. The function finishes by returning a response, either the one the next handler produced, as here, or a replacement.

**Step 3.** Register the function when the client is created.

```python
client = Anthropic(middleware=[logging_middleware])
```

**Step 4.** Delete the print statements at the call sites.

The output differs from the old code in one respect. Middleware runs on each attempt, so a request that the SDK retries automatically prints a pair of lines for every attempt. This version is synchronous and suits the `Anthropic` client; `AsyncAnthropic` takes async middleware only.